Nine tools sharing the prefix `tio_mcp_apps_` appear in one Claude marketplace listing. Four have `aqi` in their names: `tio_mcp_apps_show_aqi_6`, `tio_mcp_apps_show_aqi_mini`, `tio_mcp_apps_show_aqi_pollen` and `tio_mcp_apps_show_aqi_pollutant`. Four more are `tio_mcp_apps_show_current_6`, `tio_mcp_apps_show_fire`, `tio_mcp_apps_show_summary` and `tio_mcp_apps_show_upcoming`. The remaining one, and the only name without `show`, is `tio_mcp_apps_list_widgets`. This set of nine belongs to the Tomorrow.io Weather MCP App, which renders weather widgets in Claude conversations.